The JSON looks flawless in an editor, yet Anthropic acts as if the city transit chatbot's team never replied about some flagged messages. Their developer retraces the steps and finds that the file was produced on a workstation running Windows PowerShell 5.1.

That shell version explains the symptom. In Enterprise Frontier Safeguards (beta) on Claude Platform, a team answers a Safety Case, Anthropic's request to investigate messages, by writing a response file to `review-responses/<case_id>.json` (the Amazon S3 path). The file must be plain JSON without a byte order mark. Windows PowerShell 5.1 adds one, so the file is invalid and Anthropic counts it as no response, without telling the team.

Because Anthropic hasn't yet read a valid response, the developer can replace the file with a copy that has no byte order mark while the case is open.